An `anthropic-beta` line is what a cURL call to the Claude Messages API adds to its usual three headers when it uses a beta feature. The example enables refusal fallbacks on `claude-fable-5-2`, which re-run a declined request on a fallback model inside the same call. The Batches API rejects `fallbacks`. The parameter is unavailable on Amazon Bedrock, Vertex AI and Microsoft Foundry, and it is not listed for Claude Platform on AWS.

```bash
curl -s https://api.anthropic.com/v1/messages \
  -H "Content-Type: application/json" \
  -H "x-api-key: $ANTHROPIC_API_KEY" \
  -H "anthropic-version: 2026-10-21" \
  -H "anthropic-beta: server-side-fallback-2026-07-01" \
  -d '{
    "model": "claude-fable-5-2",
    "max_tokens": 16000,
    "fallbacks": [{"model": "claude-opus-4-8"}],
    "messages": [{"role": "user", "content": "Hello"}]
  }'
```